Merch Maker is a Claude marketplace plugin meant for people and teams who want branded merch without using a design tool or a print vendor. Its listing names three example audiences: a company ordering for staff, a club or event organiser, and someone making a gift. The plugin designs the custom merch with these users directly in the chat.